**Design note: a Daily reports page backed by a Skill**

**Goal.** Each project in our project management app has an activity log. A one-click Generate report button should turn that log into a daily status report through the Claude API, and reports should look alike no matter which project manager clicks.

**Approach.** We will use a Skill: a folder of instructions, scripts, and resources that Claude loads dynamically for a specialized task. Its central file, SKILL.md, is a packaged set of instructions that we upload one time and attach to any `messages.create` call that needs it.

**Division of responsibility.** The design separates what stays fixed from what changes per request.

- Packaged in the Skill ahead of time: which sections the report has, its tone, how to summarize, and how to handle blockers.
- Supplied at request time: the activity log, passed as a plain string.

With the procedure in SKILL.md, the user prompt shrinks to a single line asking for the daily status report, followed by the log.

**Runtime requirement.** On the Claude API, Skills run inside the container of the code execution tool, so each report request must enable that tool. In Python the argument is:

```python
tools=[{"type": "code_execution_20250825", "name": "code_execution"}]
```

That container is what allows the Skill's procedure to do real work, for example running scripts in a terminal.

**Expected result.** Output is standardized across the whole feature. All project managers get matching structure, tone, and sections in one fixed order, and no one copy-pastes a template into a prompt.